Why would someone at Anthropic look at a customer's retained prompt or response at all? For a Claude Platform organization with Access Transparency enabled, the answer is either a safety review or the response to an incident, and nothing else. Access Transparency is the feature that logs such views to the Compliance API Activity Feed. One of its design principles is that human access happens only under a reason code that Anthropic has published.